**A bash call in a response that ran out of tokens**

Imagine the orchestrator's reply includes a bash or Workflow call but reaches the 64000-token output cap. Anthropic's orchestration mode example for Claude Platform (Python SDK, `claude-opus-5-6`) runs no command and launches no subagent for it. The call is answered anyway, with an error result that explains why nothing happened, and the agent loop keeps going. The trigger is a `stop_reason` of `max_tokens` on a response holding `tool_use` blocks, and each of those blocks gets a reply like this:

```python
{
    "type": "tool_result",
    "tool_use_id": block.id,
    "content": "cut off at max_tokens, so not run",
    "is_error": True,
}
```